Getting `model_does_not_support_mid_conversation_system` back from the Claude Managed Agents beta API means that system-level context was sent to a session whose primary model does not accept it. The rejected event is `system.message`, and acceptance is limited to certain models. On a model that supports it, the event appends privileged context at the system level, which takes effect for the accompanying turn and stays in effect for all later turns.